A kick-off hackathon is the launch method that Anthropic's guide "Scaling agentic coding across your organization" recommends for bringing Claude Code to a whole organization. The guide prefers it to a phased rollout, which leaves teams waiting their turn. At the hackathon, pilot users, the developers who tried Claude Code first, become mentors who share prompts and techniques while everyone learns together. The guide says this creates network effects that accelerate adoption and organic learning.